`efs_edc_20261119` is the attestation key that marks a new user profile as eligible for Enterprise Frontier Safeguards (EFS, beta) on Claude Models on Google Cloud (Google managed). It holds the `elst_` ID of the eligibility list downloaded from Anthropic. Ask the Anthropic account team about end customers missing from that list. The Python SDK call also takes a name, the default workspace's ID and a beta value:

```python
client = anthropic.Anthropic()

profile = client.beta.user_profiles.create(
    name="Example Co",
    policy_attestations={
        "efs_edc_20261119": {
            "type": "list",
            "eligibility_list_id": "elst_011CZkZEw1jJdr7oATSiWoB2",
        },
    },
    workspace_id="wrkspc_01JwQvzr7rXLA5AGx3HKfFUJ",
    betas=["platform-efs-attestation-2026-11-05"],
)
```